Anthropic's mcp-proxy, the proxy container in an MCP tunnel deployment, validates the IP address of each upstream MCP server it forwards to. The upstream must be reachable from the proxy container and must resolve to an RFC1918 private address, meaning one in `10/8`, `172.16/12` or `192.168/16`. By default the proxy refuses public and loopback upstreams as protection against server-side request forgery (SSRF). When the upstream server is containerized, the `/create-docker-mcp-tunnel` command adds it to the same Docker Compose file so that it shares the proxy's network.